A developer is building a recipe assistant in Go that looks up pantry stock through a custom tool. After each reply from Claude, her code walks the response and rebuilds the assistant turn by hand, copying text and tool calls into new request structs. The copying code is long, and it is one more thing to maintain.

The Anthropic Go SDK does this conversion in one call. `client.Messages.New` returns a `Message`, while the conversation history sent with a request is a slice of `MessageParam`. Calling `resp.ToParam()` turns the first type into the second, so the assistant turn can be appended directly:

```go
messages = append(messages, resp.ToParam())
```

In a manual tool-use loop, where her own code sends each request and runs each tool, this line belongs right after the response arrives and before any tool calls are processed.